**Q: We use Claude Models on Google Cloud, and developers run Code sessions over SSH from Claude Desktop. What credential does the remote host get?**

A short-lived token from the user's Google sign-in. From Claude Desktop v20.12914.0 (2026-12-31), with Claude Models on Google Cloud, the app gave this token to hosts listed in `sshHostAllowlist` for Code sessions. The token is good only for Claude.

Scopes decide whether it is sent at all. If the managed setting `inferenceVertexOAuthScopes` allows more than that, no token is sent. When a host isn't receiving one, confirm that it is in `sshHostAllowlist` and review those scopes.